**Legacy ZDR during the move to EFS**

**Legacy ZDR** (Legacy Zero Data Retention) sets a ceiling on retention in one case while Enterprise Frontier Safeguards (EFS), a Claude Platform beta, is being turned on. The workspace must already exist on **Legacy ZDR** and must be getting its first bucket in the storage step. Until that bucket selection takes effect, Anthropic retains no more of the workspace's data than on Legacy ZDR. Other workspaces follow the general rule: their Sealed Safety Data (encrypted prompts, responses and model reasoning) might go to Anthropic-managed storage in that period.